"But the thread worked five seconds ago," says a developer whose brewery management app has just failed to report a finished fermentation analysis. His code handles expired threads only after long idle periods.

With async tools on a message thread in the Claude Messages API, that assumption doesn't hold. A continue request (any request after the one that started the thread) that sends a result can return a 404 error with the code `thread_not_found`, even on a thread that was just used. Some threads don't accept late results at all, and this error is the only thing that tells you so. A late result is the outcome of an async call that is delivered after the call's first result.

The app should therefore be ready for `thread_not_found` every time it sends a late result, and recover by replaying the conversation in a new create request that includes the result.